`use-zapier.md`, the Zapier reference of the build-connector skill in Anthropic's Small Business plugin, includes a step that tests a new Zapier connection against the business owner's actual use case. Claude is told to call `inspect_zapier_actions` with the `tool_name` of the chosen read action to get its exact parameter schema. It then calls `execute_zapier_read_action`, shows the owner the real data that came back, and asks whether it is correct. The reference calls this the only way to confirm that the connection is reading the owner's actual data and that nothing was quietly left unmapped.